**`pagingEachItem()`: walking the whole model list in PHP**

`pagingEachItem()` is a method on the page object that a list call returns in the Claude API PHP SDK. Iterating over it fetches every item of the list, including those beyond the first page. For models, each loop variable is one model whose `id` can be printed:

```php
foreach ($client->models->list()->pagingEachItem() as $model) {
    echo $model->id, "\n";
}
```

Its sibling `getItems()` has a narrower job: it gives back the items on the current page and nothing from later pages.